A fintech team has one Claude Opus 4.7 integration behind three features: an agent that patches failing payment-reconciliation scripts, a tool that explains unusual ledger entries, and a bulk job that tidies merchant names on a tight budget. Everything currently runs with identical settings.

The effort parameter, `output_config.effort` in the Messages API, sets how many tokens the model spends, so each feature can get its own level. On Claude Opus 4.7, coding and agentic use cases such as the patching agent begin at `xhigh`. The ledger explanations depend on intelligence, and for most workloads of that kind `high` is the minimum. The budget-bound job can drop to `medium`. Moving anything to `max` is justified only when evals show measurable headroom at `xhigh`.

```python
response = client.messages.create(
    model="claude-opus-4-7",
    max_tokens=4096,
    messages=[{"role": "user", "content": "Explain this ledger entry: ..."}],
    output_config={"effort": "high"},
)
```